**I'm new to MCP auth. If it's built on OAuth, why does OpenID Connect keep coming up in the discussions?**

The Model Context Protocol (MCP) does base its authorization mechanism on OAuth 2.1. OpenID Connect (OIDC) enters the picture because many real-world deployments run Authorization Servers that implement OIDC as well. Proposal SEP-2207, created on 2026-02-04, made this observation and pointed to the handling of refresh tokens as a key difference between pure OAuth and OIDC. In particular, OIDC has the `offline_access` scope, which lets a client ask for a refresh token explicitly, and pure OAuth 2.1 has no standard equivalent. The proposal is a historical record, and the current MCP specification holds the authoritative requirements.